**A setup checklist with one line too many**

The setup checklist for a museum audio-guide generator has three blank destination lines: one for encrypted data, one for readable conversations, and one for safety review records. Enterprise Frontier Safeguards (EFS, in beta) needs only two, because a workspace's **Enterprise Frontier Safeguards** card has two storage settings.

**Sealed Safety Data storage** decides where Anthropic sends the prompts, responses, and model reasoning that it encrypts in its own format. This setting is mandatory, and the only choices are storage the customer owns.

**Safety Case and Transcript storage** decides where both Transcripts (readable prompt-and-response copies) and Safety Cases go. The two share one bucket, and a team can't take one without the other.

The developer merges the second and third lines into a single entry and marks the first line as required.